**Q: How did Claude Cowork catch on with product managers at HubSpot? Was it a slow rollout?**

It moved quickly, according to Kolin Koehl, HubSpot's Sr. Director of Product Management and GM of Service Hub. In Anthropic's Q&A with nine HubSpot leaders about Claude Cowork, a product that gives Claude access to local files and lets it complete tasks autonomously, Koehl was asked what was most surprising about how Cowork had spread inside the company. Koehl's answer was "How quickly it clicked for PMs," meaning product managers. In Koehl's account, Cowork started as a pilot, and that pilot immediately turned into onboarding HubSpot's entire PM organization.